One integration for all AI connections is what Anthropic says developers need when they follow a shared open standard. Notion, Figma or Asana, for instance, can each build one server and have it work with every AI assistant that has implemented the matching client. Whoever publishes such a server, whether a developer or a company, gets compatibility with any client. The standard is the Model Context Protocol, and the single integration is called an MCP server.